**Q: Say I deny a folder inside my writable project. On Windows, srt also stops the sandboxed process from just renaming or deleting it through the parent directory, doesn't it?**

It does. For each `filesystem.denyRead` or `filesystem.denyWrite` path, Anthropic Sandbox Runtime (srt) on Windows (alpha) writes two things: an inheriting DENY ACE (access control entry) on the target, and an inheriting `FILE_DELETE_CHILD` DENY on the target's parent. The `allowWrite` grant on the working tree also leaves out `FILE_DELETE_CHILD`. Between the parent's DENY and that withheld right, the sandboxed process cannot rename or delete a denied path by way of its parent directory.